Before letting an assistant change how her reports look, Priya, who owns a yoga studio, wants to know what will happen and in what order. The brand-style skill in Anthropic's Small Business plugin, which sets an owner's brand look and output preferences, gives Claude five steps to follow. First, Claude shows what is set now. Second, it captures the brand, from a website link or a plain-words description. Third, it previews the candidate brand on a sample page before anything is saved. Fourth, it asks how outputs should arrive, for example as visual pages or as Word docs. Fifth, it saves, with the owner's approval. Because saving comes last and waits for a yes, Priya sees the look and the values to be stored before her business profile changes.